Knowing a streamed Claude response's ID is not the same as being able to continue from it. An agent loop that streams on the Messages API with message threads (beta; every request sends the `message-threads-2026-08-12` header) learns the ID at the beginning of the stream. If the loop uses it as `previous_message_id` straight away, while output is still arriving, the continue request can fail with a 404. The safe order has two events: capture the `id` from `message_start`, then hold the follow-up request until `message_stop` has arrived.